At a small agency, an engineering lead tallies the work of wiring an AI model into the team's file storage, chat app and design tool. Each one looks like a separate project with its own code, and he asks whether it has to be this way.

It used to be. Before the Model Context Protocol (MCP), every application and database required custom code to connect with large language models: Google Drive needed its own integration, Slack needed another, and Figma yet another. MCP, an open standard created at Anthropic, replaces that pattern with a single, standardized format for connecting these tools to Claude and other AI applications. An application exposes its tools and data through an MCP Server, and the AI application reaches them through an MCP Client, using the same format each time.